The diligence-issue-extraction skill in Anthropic's corporate-legal plugin (claude-for-legal repository) loads its context from two files. The practice-level file supplies the diligence categories, materiality thresholds and issues memo format, while the deal file supplies deal-specific thresholds and the location of the virtual data room (VDR):

```
~/.claude/plugins/config/claude-for-legal/corporate-legal/CLAUDE.md
~/.claude/plugins/config/claude-for-legal/corporate-legal/deals/[code]/deal-context.md
```

If `deal-context.md` does not exist, the skill tells Claude to ask which deal the work is for.